**Side by side: two ways to reach an order API from Claude Managed Agents (beta)**

An agent that answers customer emails needs order details. It can call the API itself from a shell, or ask your application through a custom tool.

| | `bash` with a credential | Custom tool `lookup_order` |
| --- | --- | --- |
| What it can do | Run any command, including requests to allowed hosts | Look up one order by ID |
| Who runs it | The agent, as a built-in tool | Your application |
| Credential | The agent uses one | The agent needs none, since your application holds the API key |
| Counted as powerful | Yes | Custom tools count when they write or send data |
| Policy when reading emails | `always_ask`, if `bash` must stay | Can remain `always_allow`, provided the tool only reads and the application checks its calls |

A *powerful tool* is one that text in an outsider's email might steer toward harm. The list covers `bash`, `write`, `edit`, `web_fetch`, `web_search`, MCP and custom tools that write or send data, and any tool that uses a credential.

The right-hand column is the recommended choice for an agent that reads tickets, emails or uploads. You declare the tool as an entry in the agent's `tools` array with `"type": "custom"`, a `name`, a `description` and an `input_schema`. The safeguards live in your code: validate the input of each call, confirm that the order belongs to the sender, and limit what the tool can touch.

The two columns match two of the three designs for an agent that reads untrusted input and also acts: one narrow custom tool, or a person's approval through `always_ask`. The third divides the work inside one multiagent session, where a lead agent assigns tasks to a fetcher that reads the web and a writer that changes files or records.